Claude Sonnet 5.6's breaking changes number nine, and each can affect Claude API code written for Claude Sonnet 5.5:

1. Thinking can't be disabled.
2. Responses can start with thinking blocks.
3. Editing earlier turns returns an error by default.
4. Structured outputs have a new stop reason for rare schema mismatches.
5. Most nonstandard schema keywords return an error.
6. Computer use requires the toolset.
7. The advisor tool (beta) accepts fewer advisors.
8. Some MCP server names return an error.
9. Extended batch output isn't available.